**My script changes telemetry destinations with an Admin API key. Admin keys can do that, so why did it stop working?**

They no longer can. Since December 9, 2026, API keys from the Claude Console, Admin API keys included, can only view and test telemetry destinations. Adding, changing, disabling, or deleting a destination needs one of these routes:

- the Claude Console,
- the `ant` CLI, signed in as an admin,
- a service account's `org:admin` token.

For your script, the service account token is an option that replaces the key. Whenever you use a sign-in or a token, leave the `ANTHROPIC_API_KEY` environment variable unset.